**My `sk-ant-admin01-...` key handles all our other org automation, yet it gets a 403 on remote session transcripts. Which credential am I supposed to send?**

Admin API keys can't call the Compliance API's session endpoints, so 403 Forbidden is the expected result. Send a Compliance Access Key that has the `read:compliance_user_data` scope. The chat, file, and project endpoints use that same key and scope. Only Claude Enterprise organizations can use the endpoint, and coverage of some products is in beta.

Put the session ID in the path and the key in `x-api-key`:

```bash
curl --fail-with-body -sS \
  "https://api.anthropic.com/v1/compliance/apps/sessions/remote/cse_01WpQrStUvXyZaBcDeFgHjK6/messages" \
  -H "x-api-key: $ANTHROPIC_COMPLIANCE_ACCESS_KEY" \
  -H "anthropic-version: 2026-10-21"
```

The response contains the transcript's first page of messages.